**A scheduled run of the Daily brief agent**

Each scheduled run of the Daily brief agent, a Claude Managed Agents quickstart, is a fresh session. The cron schedule in `deployment.md` starts it, and it follows the run steps in `agent.md` under a budget of $5 per run. The session reads `/mnt/memory/preferences/preferences.md` from a read-only memory store. It both reads and writes `/mnt/memory/state/`, where bookmarks, the ledger, notes and run records are kept.